Mei is linking her nonprofit's volunteer Slack workspace to its Claude organization, and a dialog is asking for a code. She typed "@Claude connect please" in a channel shared with a partner charity and still has nothing to paste.

The dialog belongs to Claude Tag, which runs `@Claude` in Slack, and it wants a pairing code that Claude sends in reply to one exact message:

```
@Claude connect
```

The message must contain no other text, so "please" has to go. She sends it in a channel of the new workspace, either as a new top-level message or in a thread where Claude isn't already working. The channel should belong to just that workspace, because Claude can decline to reply in guest and shared channels. Mei then pastes the code into the dialog.